Five of the `error_code` strings defined by the beta Claude Tag API are `api_key_scope_missing`, `organization_level_scoped_api_key_required`, `claude_tag_credentials_not_enabled`, `claude_tag_writes_not_enabled` and `compliance_configuration_restricted`. Every one of these codes lives in a dedicated error-details object whose name mirrors it. The code `claude_tag_writes_not_enabled`, for instance, is the value in `BetaClaudeTagWritesNotEnabledErrorDetails`, and `api_key_scope_missing` is the value in `BetaAPIKeyScopeMissingErrorDetails`.